An append-only form, in Claude API preserved thinking, is a way of changing a conversation without altering anything already sent. It matters on models such as Claude Fable 5.2, whose thinking blocks must match the earlier `system` prompt, `tools` and messages. Four shapes lack a natural one unless a beta is available: keep-tail compaction and background compaction need `compact-2026-09-04`, while same-name tool definition changes and connectors that re-list their tools need `inline-tools-2026-09-15`. For tools, a rename-and-withdraw form exists without the beta, though it is rarely worth it. Check platform availability before relying on either beta.